Ravi is a contractor who joined a four-person software team midway through a project. The team keeps its knowledge in a shared memory that its AI assistants use, and he does not yet know how to operate it. His first question is a practical one: how do I pass a task to someone else?

The team's memory is KoalaFix, a connector in the Claude marketplace, and it includes two tools for questions about itself. The `docs_search` tool searches KoalaFix's help pages, and the `docs_read` tool reads them. Together they answer "how do I..." questions from KoalaFix's own docs. Ravi can put his question to his assistant and get an answer drawn from those help pages. These two tools are separate from `recall`, which answers what the team itself already knows.